Where a participant lands after leaving a meeting is the one thing that must be specified when initializing Client View in the Zoom Meeting SDK for Web. The example in the Zoom plugin also passes `patchJsMedia: true`, `disableCORP: !window.crossOriginIsolated` and a pair of `success` and `error` callbacks to `ZoomMtg.init()`, but only the redirect URL is required. That string option, set to `'/meeting-ended'` in the example, is `leaveUrl`.